A web app that embeds Zoom meetings may need to send HD video at 720p, show a gallery of up to 25 videos, or give webinar attendees 1080p video. It may also want background noise suppression, virtual backgrounds, or tab audio sharing in Chrome/Edge. According to the Meeting SDK Web reference in the Zoom plugin from Anthropic's knowledge-work-plugins repository, every one of these depends on the same JavaScript shared-memory API: SharedArrayBuffer.